**Q: We're a small team, and it seems simpler to generate the Zoom Video SDK token inside our Android app. The Zoom plugin is fine with that, isn't it?**

It isn't. The Android design guidance in the Video SDK skill of the partner-built Zoom plugin, part of Anthropic's knowledge-work-plugins repository, says: "Keep token creation strictly backend-side." The plugin's architecture reflects that rule. The app's Session ViewModel/Controller goes to a Token API, and behind that API sits a server-side signer of JWTs (JSON Web Tokens) that uses the Video SDK app credentials. Your Android code asks for a token through the Token API, and the creation and signing happen on your backend.